Before a wealth firm's managing director signs off on new software, she writes three questions on a notepad. Can it act without one of her people agreeing? Will there be a record of what happened? What becomes of the information it sees?

Anthropic's list of controls in Claude for Financial Advisors lines up with those questions. The company describes them as the controls regulated firms need, and names three: advisor approval on every action, audit trails, and no training on clients' data. Approval on every action fits the way the offering works, since Claude drafts follow-ups, CRM updates and compliance checks for the advisor to review and approve. These are Anthropic's own statements about the offering. The on-demand webinar "Inside Claude for Financial Advisors" covers the three controls among its topics, which gives the director a place to hear them explained.